**Three gates between a new CA and a revoked one: Claude Enterprise MCP tunnels**

Setup can add a certificate authority (CA) to an MCP tunnel whose install lost its stored one. Switching to that CA passes through three gates, on Helm and on Docker Compose alike. For a research preview tunnel, the procedure holds only from release 3.0.0.

| Gate | Question | Passes when | If it doesn't pass |
|---|---|---|---|
| Signature | Did the stored CA sign the stored server certificate? | `openssl verify` prints `OK` | Stop and revoke nothing |
| Fingerprint | Is the install's CA the one that setup added? | An Owner finds that they match | Revoke nothing, and replace the CA that setup created |
| Tool call | Does the tunnel work on the new CA? | The test passes | Revocation hasn't been reached yet |

The signature gate uses OpenSSL 3 and the same options in both deployments, followed by the path of the CA file:

```bash
openssl verify -no-CApath -no-CAstore -CAfile ca.crt
```

Helm pipes the server certificate into this command, while Docker Compose runs it with `sudo` and names `data/ca.crt` and `data/tls.crt`.

The fingerprint gate needs two roles. The operator prints the install's CA fingerprint, and an Owner (Owner or Primary Owner) compares it with the added CA on the tunnel's page in claude.ai.

Past the third gate comes the final step, which follows "Revoke an unused certificate". That procedure builds a list of the CAs that the tunnel's installs use, including stopped installs, and has an Owner compare it with the unrevoked CAs under **Certificates**. The old CA is the one that doesn't appear on the list. Revocation takes effect at once: requests fail on any install still using that CA until an Owner adds it again or you replace it.